# Design note: command or tool for issue tracker access in a Claude Code mod

**Context.** The mod needs to bring issue tracker data into a Claude Code session. A mod's JavaScript hooks run when events fire, and they act by calling the mods API, which covers adding commands and tools, calling a model, timed work between events, messaging other sessions, and access to files, processes and the network. The network part handles the lookup. The open question is who triggers it.

**Option 1: a command.** The user runs a command, so its registration fields face the user. Its `description` is shown in the list that opens on typing `/`, and its `argumentHint` appears in the prompt once the command and a space are typed, in the way `/standup [days]` does. Adding `immediate: true` to `$.command.register` would allow it to run while Claude is working.

**Option 2: a tool.** Claude calls a tool, so the user only has to ask about a ticket. The handler reads arguments from fields of `e` and returns `{ result: ... }`, which Claude reads as the tool's result.

**Decision.** The lookup becomes a tool named `ticket` in the plugin `my-mod`. The handler returns a result on both paths so that Claude learns when a lookup failed:

```javascript
on('tool.call', { tool: 'mcp__my-mod__ticket' }, async ($, e) => {
  const response = await $.http.fetch('https://tickets.example.com/api/' + encodeURIComponent(e.id))
  return { result: response.ok ? response.text : 'Lookup failed with status ' + response.status }
})
```

**Registration timing.** The tool is registered in `session.start`, as a command would be. Claude Code holds the first prompt until that hook finishes, which makes the tool available on turn one.